`info` and `debug` are the two values of `ANTHROPIC_LOG`, the environment variable that turns on logging in the Anthropic Python SDK. The SDK logs through Python's standard library `logging` module. The `info` level produces a line for each request. The `debug` level adds request bodies, which puts your prompts in the logs. Credentials can also show up in debug logs, so keep those logs private.

```bash
export ANTHROPIC_LOG=debug
```